Whether you pay for a claude.ai subscription, pay for API usage through a Claude Console account, reach Claude through a third-party provider like Microsoft Foundry, or use a Claude apps gateway that your organization runs, you can chat with Claude beside your files. Each of these four routes is supported by the Claude Code extension for VS Code.